**Listing threads in my Managed Agents session returns one more than the subagents I expected. What's in these objects, and how do I tell them apart?**

The extra entry is likely the primary thread, the session-level stream carrying the coordinator's trace, which is included in the list. In Claude Managed Agents (beta), each `SessionThread` carries `id`, `status`, `agent`, `parent_thread_id`, `workflow_run_id`, `archived_at`, and optional `stats` and `usage`. The `status` value is `running`, `idle`, `rescheduling` or `terminated`.

Two fields help with sorting. `parent_thread_id` is null for the primary thread, which is how you spot it. `workflow_run_id` is null except on threads that belong to a workflow run, a job started through dynamic workflows. Handle `stats` and `usage` as possibly absent.